**Sending a tool's output back in an MCP sampling conversation**

After a Model Context Protocol (MCP) server has run a tool itself, it returns the output in a message with `role: "user"` on the next `sampling/createMessage` call. In the schema of SEP-1577 (created 2025-09-30; Final, historical, not the authoritative current specification), the block has `type: "tool_result"` and a string `toolUseId`. The output goes in `content`, typed `ContentBlock[]`, and in `structuredContent`, typed `object` and not marked optional. A boolean `isError?` and a `_meta?: { [key: string]: unknown }` map may be added. The name of this type is `ToolResultContent`.